**Class reference: who does what when tracing the Anthropic PHP SDK with OpenTelemetry**

Four classes handle registration, propagation, client settings and application spans. In the entries below, `$tracerProvider` is an OpenTelemetry tracer provider, the object that creates spans (records of individual operations).

**`OpenTelemetry\SDK\Sdk`** registers a tracer provider globally through a builder. After the chain runs, a plain `new Client()` follows, with no tracing options:

```php
Sdk::builder()
    ->setTracerProvider($tracerProvider)
    ->setPropagator(TraceContextPropagator::getInstance())
    ->buildAndRegisterGlobal();

$client = new Client();
```

**`OpenTelemetry\API\Trace\Propagation\TraceContextPropagator`** is the propagator in that chain, obtained with `getInstance()`. A propagator carries trace context in request headers. An OpenTelemetry for PHP setup that is built in code has none registered, which is why `setPropagator()` is part of the chain.

**`Anthropic\Client`** accepts tracing settings through its `openTelemetry` named argument. The following client uses a specific tracer provider, and its traces record content:

```php
$client = new Client(
    openTelemetry: ['tracerProvider' => $tracerProvider, 'traces' => ['contentMode' => 'content']],
);
```

**`OpenTelemetry\API\Globals`** is the starting point for an application span placed around an SDK call. It leads to a tracer, the tracer builds and starts the span, and `activate()` returns a scope. The SDK call goes in `try`. In `finally`, the scope is detached and the span is ended:

```php
$tracer = Globals::tracerProvider()->getTracer('my-service');
$span = $tracer->spanBuilder('summarize_issues')->startSpan();
$scope = $span->activate();

try {
    // Anthropic SDK call goes here.
} finally {
    $scope->detach();
    $span->end();
}
```